**`chatSessionRetentionDays`, `coworkSessionRetentionDays` and `codeSessionRetentionDays`**

These three integer keys joined Claude Desktop's managed configuration in v1.52386.0 (2026-09-10). They hold the Chat retention period, the Cowork retention period and the Code retention period, in that order. The names above are the MDM keys, used for plist or registry deployment. Administrators who deliver configuration as JSON, through a local file or bootstrap remote configuration, set the same values inside a `sessionRetention` object under shorter names:

```json
{
  "sessionRetention": {
    "chatDays": "<integer>",
    "coworkDays": "<integer>",
    "codeDays": "<integer>"
  }
}
```